Diego, a freelance backend developer, uses Claude Code with Sonnet 5 through Amazon Bedrock. His habits were built around sessions that hold 200K tokens, and he would like to keep that size without changing models.

Sonnet 5 and later, Opus 4.7 and later, and the Fable models run with a 1M token context window by default on Amazon Bedrock, on both the Invoke API and the Mantle endpoint. Haiku 5.5 does too on the Invoke API. One environment variable keeps the window at 200K. In Bash or Zsh:

```bash
export CLAUDE_CODE_DISABLE_1M_CONTEXT=1
```

With `CLAUDE_CODE_DISABLE_1M_CONTEXT` set to `1`, Diego stays on Sonnet 5, and Claude Code keeps a 200K window in place of the default 1M one.